A hotel group runs a Slack workspace per brand, and one chefs' channel is shared across its Enterprise Grid. The chefs want Claude quiet there. A developer looks at one workspace's inherited setting, sees that Claude is off, and prepares to remove the channel from Claude Tag.

Two things argue against it. First, the usual check, calling List Slack Workspaces with `include_inherited` set to `true` and reading `enabled`, isn't enough for a Grid-shared channel, so it doesn't show that Claude will stay off. Second, removal may not clear everything: the memory and other data of a channel shared across an Enterprise Grid can remain.

When Claude must stay off in such a channel, the developer should keep the channel and limit Claude in it. The Claude Tag API is a beta available only to Claude Enterprise organizations.